`EQUIVALENCE.json` is the artifact of the equivalence stage in the Code Modernization plugin, which aims to prove that new code behaves like the old. The file records how many cases were executed, how many came out the same and how many differ. The `modernize-status` command reads it strictly: any case that differs is a failure, any missing case is a failure, and so is a result in which zero cases were executed.